**`context?.signal` in a custom tool (self-hosted environments, Anthropic TypeScript SDK)**

`context?.signal` is the cancellation signal available from the second argument of a custom tool's `run` function. When the Anthropic TypeScript SDK's beta helpers serve managed-agents sessions from a self-hosted environment, a tool call can be cancelled by an interrupt or by the 325 s limit. A custom tool should honor the signal, for example by handing it to the async operation it awaits.

```ts
run: async (input, context) => {
  const response = await fetch(input.url, { signal: context?.signal });
  return await response.text();
},
```